Joe Stych, Head of Product Marketing at Zapier, set up Claude Cowork for homepage concepting with three connections: Zapier's homepage, a custom skill he built with the team's product marketing (PMM) guidelines, and internal tools reached through Zapier MCP. That last connection let Cowork pull context such as Slack threads and Glean searches. The workflow begins with two key inputs, the existing homepage as the baseline and project-specific product marketing guidance covering voice, positioning intent, and operating context. Stych said these are loaded through custom skills, which are reusable instructions.